About 32.5cm is the footnote box width for a 16:9 pitch slide, and about 24cm is the width for a 4:3 slide, figures that accompany the rule of keeping content inside the slide edges. Contrast has worked examples too: dark blue, dark green and black backgrounds take white or light text, whereas white, light gray and light yellow backgrounds take black or dark text. Both details appear among the MUST requirements of the pitch-deck skill in Anthropic's financial-services GitHub repository.